**One participant's QoS versus a list of participants' QoS in Zoom**

Whether a Zoom dashboard call fetches quality of service (QoS) data for a single participant or lists it across participants decides which granular OAuth scope applies. The single-participant scopes use the singular "participant", and the list scopes add `list_` and the plural "participants":

```
dashboard:read:meeting_participant_qos
dashboard:read:list_meeting_participants_qos
dashboard:read:webinar_participant_qos
dashboard:read:list_webinar_participants_qos
```

Each takes `:admin` or `:master` at the end. This split appears in the Dashboards table of `granular-scopes.md`, part of the partner-built Zoom plugin in Anthropic's knowledge-work-plugins repository.